Printing all model IDs, not just those on one page, needs no hand-written paging loop in the beta Anthropic Rust SDK. List methods return one page at a time by default, but the SDK can request the additional pages itself while you read items one by one:

```rust
let mut models = client.models().list(ModelListParams::new()).auto_pager();
while let Some(model) = models.try_next().await? {
    println!("{}", model.id);
}
```

The loop reads with `try_next().await?`, and the method that enables this behavior is `auto_pager()`.